**Q: Someone told me a CoCounsel customer expected it to cut their time in half. Did anyone really say that?**

Yes. Pete Mayolo, Owner and President of Mayolo and Associates, said it about CoCounsel, the Thomson Reuters AI platform that Claude helps power. His full remark in Anthropic's customer case study was, "From a time-saving perspective, I can easily see it cutting the time in half, maybe even more." The figure is Mayolo's own expectation of what the tool could save, offered as one customer's view.